**Before a campaign goes out through the Email Marketing for GoHighLevel plugin, I get to see the audience size and time zone, don't I?**

Yes. In the Email Marketing for GoHighLevel plugin from MakeBox, the schedule-email-campaign skill handles scheduling or sending an email campaign in GoHighLevel, and it does so after showing you four things: the exact subject, the sender, the audience with its size, and the date with the time zone. The plugin's Claude marketplace listing also says a campaign is scheduled "after your yes." The skill is meant for requests such as "schedule the newsletter."